A wine shop generates tasting notes with Claude through Amazon Bedrock. Its developer assumed that changes to old prompt helpers in the `anthropic` Python SDK would concern only the standard client, yet after the move from 0.x to 1.x the first line of the notes module no longer imports:

```python
from anthropic import AI_PROMPT, HUMAN_PROMPT
```

Those two constants marked the turns in a Text Completions prompt string, and 1.x removes both `anthropic.HUMAN_PROMPT` and `anthropic.AI_PROMPT`. The `Completion` types are gone too, along with the `client.completions.create()` method. The removal covers `AnthropicBedrock` as well, so running on Bedrock does not preserve the old interface.

To fix the module, the developer deletes the import, drops annotations that name `Completion` types, and ports each call to `client.messages.create()`, where turns are entries such as `{"role": "user", "content": "..."}` in the `messages` list.